**`ifVersion`: compare-and-set for mod files and stores**

`ifVersion` is the compare-and-set option for mods, the plugin code that extends Claude Code. Claude Code 2.1.333 (November 30, 2026) added it in two places. For files, `$.fs.stat` returns a `version`, and `$.fs.write` and `$.fs.remove` accept `ifVersion`. For `$.store`, a mod reads a key with its version, then calls `set` or `delete` with `ifVersion` to act only while the key stands at that version.